**Q: Does Microsoft set its own token rates for Claude in Microsoft Foundry? I expected Azure-specific prices per model.**

The rating is done by Anthropic, in USD, at the standard per-model, per-feature rates found in the Claude model pricing table. Claude in Microsoft Foundry bills through the Azure Marketplace using Claude Consumption Units (CCUs). After rating your token usage, Anthropic applies any negotiated discount, converts the amount at $0.01 USD per CCU, and reports the quantity to the Azure Marketplace every hour.

For example, Claude Sonnet 5.6 output is priced at $10 per million tokens, so a million output tokens at standard pricing with no discount are metered as 1,000 CCU. On the Azure bill, your usage appears as a single CCU line item.